**Changing instructions or shrinking context in a Claude Fable 5.2 session**

During a long session, a developer may need new instructions, different tools or a shorter context. Rewriting `system`, `tools` or earlier messages invalidates Claude Fable 5.2's later thinking blocks, and sending them back returns a 400 error by default. Instruction and tool changes go in a mid-conversation `role: "system"` message where the platform supports it, and trimming is left to server-side compaction or context editing. With `system` and `tools` fixed from the start of the session, the history stays append-only.